**`--max-tokens` in the `ant` CLI**

`--max-tokens` is a flag of `ant messages create`, the command in Anthropic's `ant` CLI that sends Claude a message. It has a hyphen, while the matching field in a raw JSON request to the Messages API is `max_tokens`, with an underscore. The first command below installs the CLI, and the second messages Claude Opus 5.6:

```bash
curl -fsSL https://platform.claude.com/install/ant.sh | sh

ant messages create \
  --model claude-opus-5-6 \
  --max-tokens 1024 \
  --message '{role: user, content: "Hello, Claude"}'
```